**Q: I've integrated a fair number of SDKs, and I'm guessing Zoom's Cobrowse SDK has an `error` event that gives me a code plus a readable description. Is that so?**

Your guess holds. The Zoom Cobrowse SDK's `error` event passes an error object to the callback, with `error.code` holding the error code and `error.message` holding the error description.

The Cobrowse SDK API reference in the partner-built Zoom plugin, from Anthropic's knowledge-work-plugins repository, subscribes to it on the `ZoomCobrowse` instance like this:

```javascript
cobrowse.on('error', (error) => {
  // error.code - Error code
  // error.message - Error description
});
```

Those two fields, `code` and `message`, are the ones the reference lists for the error object.